The special system prompt for tool use is text that the Claude API includes automatically when a request uses `tools`, and its job is to enable the model to use them. Its tokens are separate from those of the tool definitions, the `tool_use` blocks (Claude's calls) and the `tool_result` blocks (outputs sent back). To calculate a request's total cost, this prompt's token count is added to the normal input and output tokens. The count varies by model.